The competitive-brief skill in Anthropic's product-management plugin gives Claude a list of places to look when researching competitors via web search. The list covers product pages and feature lists; pricing pages and packaging; recent product launches, blog posts and changelogs; press coverage and analyst reports; customer reviews and ratings on G2, Capterra and TrustRadius; job postings; and social media and community discussions. Job postings are included as a signal of strategic direction.